**I counted seven skills in the Meta Ads Skills by PaidSync.ai plugin. Is that the full set, and what are their exact names?**

Seven is correct. The Meta Ads Skills by PaidSync.ai plugin on the Claude marketplace includes `meta-account-audit`, `meta-audience-overlap`, `meta-budget-bid-review`, `meta-campaign-build`, `meta-creative-fatigue`, `meta-lead-ads` and `meta-pixel-capi-check`. In the same order, they audit an ad account, find ad sets aimed at the same people, review budgets and bid strategies, plan a campaign from a brief, find ads that are wearing out, review and build lead ads, and check the pixel and Conversions API setup. The plugin also includes the Paidsync connector, which is listed separately from the skills.